Priority Tier, the legacy Claude API service tier for organizations with an existing capacity commitment, does not bypass rate limits. A request assigned to Priority Tier pulls from two pools: the committed Priority Tier capacity and the regular rate limits. If servicing the request would exceed the rate limits, the API declines it.